A marketing-copy platform serves hundreds of small shops through Claude on Amazon Bedrock. One morning, calls for a single shop are refused while every other shop works normally. The on-call engineer confirms that the identifier sent for that shop is well formed and comes from the usual linked AWS account.

The identifier is a user profile ID, which attributes a request to an end customer. A correctly formed ID can still be turned away: Amazon Bedrock can refuse requests for a user profile with an open restriction or ban, and Claude Models on Google Cloud (Google managed) can do the same. The engineer should therefore check whether that shop's profile is restricted or banned. Where the profile was created matters here, because profiles created on Claude Platform on AWS don't always report restrictions or bans in their enforcement fields.